# Code review: classifying failed deletes from the Claude Compliance API (Python)

This function handles errors from two calls in Anthropic's Compliance API: `DELETE /v1/compliance/apps/projects/{project_id}` and `DELETE /v1/compliance/apps/chats/files/{claude_file_id}`. The projects belong to the new projects experience, and `body` is the parsed JSON error response.

```python
def classify(status, body):
    message = body["error"]["message"]
    if status == 403 and "compliance settings" in message:
        return "still_exists_retry"
    if status == 404:
        return "confirmed_deleted"
    return "other"
```

**Comment 1: match the error code.** An organization's compliance settings can block both deletes regardless of key scopes, but the project and file calls use different wording. Branch on `error.details.error_code`, which is `organization_requires_own_api_key` or `organization_compliance_restricted`.

**Comment 2: drop the retry.** `organization_compliance_restricted` means that an organization within the key's reach disallows deleting this kind of project through the Compliance API. It must not be retried. The route to deletion is your Anthropic representative.

**Comment 3: `still_exists` is unproven.** That code can follow an earlier call that deleted the project. The same holds for the 403 with no code, whose message begins `Your API key can delete this kind of`.

**Comment 4: a 404 confirms less than this assumes.** A 404 naming a resource generally means that the ID does not exist or was already deleted, and deletes are permanent. The new projects experience is an exception. The API doesn't return every such project, and a file ID from before the file's last save usually returns 404 while the file remains.

```python
def classify(status, body):
    error = body["error"]
    code = (error.get("details") or {}).get("error_code")
    if status == 403:
        if code == "organization_requires_own_api_key":
            return "resend_with_project_org_key"
        if code == "organization_compliance_restricted":
            return "no_retry_existence_unknown"
        if code is None and error["message"].startswith(
            "Your API key can delete this kind of"
        ):
            return "resend_with_project_org_key_existence_unknown"
    if status == 404:
        return "deletion_unverified"
    return "other"
```